Someone may want to build brand guidelines without knowing where the relevant materials are kept. The Brand Voice plugin, listed in the Claude marketplace, has an agent for that situation, which goes through enterprise platforms autonomously to find design assets, transcripts and documents related to the brand. The agent is named discover-brand.